**How to complete the Starting Position Snapshot**

The Starting Position Snapshot is the exercise in the first lesson of "AI Fluency for Creative Work," a Claude Academy course. It is a set of honest notes on where you stand on AI today, written before you work through the rest of the course.

1. **Write your gut stance.** Describe your current relationship to AI in your creative work in a single paragraph. You might be curious, hostile, already using it, avoiding it or conflicted. Put down whatever is true and leave it unpolished.

2. **Pick your concern (Part I).** The course is designed to help creators navigate five concerns about AI. Choose the one that resonates most, then note the specific experience or fear behind it:
   - Authenticity anxiety
   - Dependence
   - Settling for good enough
   - Slop fatigue and guilt by association
   - "What I do is worthless"

3. **State what you want (Part II).** Finish this sentence, and keep it to one: "By the end of this course, I want to be able to..."

4. **Keep the notes.** The final lesson sends you back to the snapshot so that you can see what changed.

After the exercise comes the lesson reflection, which poses one question about origins. It asks where your present stance on AI came from and offers three candidates: analysis, experience, or the surrounding discourse. The paragraph from step 1 gives you a written stance to hold that question against.